Claude Code 2.1.322 is the earliest version that Anthropic named for getting fast mode on Google Cloud with Claude Fable 5.2. The changelog entry of November 10, 2026 gave the instruction in one sentence: "Update to Claude Code 2.1.322 or later to get it." The support reached through that update covers the Global, US, and EU regions.